New code running inside Claude's Slack sessions, and a live session swapped for a fresh one, are both possible results of editing a plugin list. The code comes from the hooks and MCP servers of added plugins, which run wherever a session uses the Bundle. The swap can happen in any channel that uses it. Both are side effects of updating a Claude Tag Bundle's plugins through the Claude Tag API, in beta for Claude Enterprise organizations.